So that nobody has to copy and paste values by hand during Zoom sign-in, the Team Chat user demo can keep the whole OAuth exchange inside the app. Pressing a button has the backend build an authorize URL carrying `state`, and the browser goes to Zoom's consent page. On return, the server checks `state`, trades the `code` for a token, saves it where the UI looks for it (a session, a database, or local storage in a demo) and sends the user back to the demo page. The partner-built Zoom plugin's runbook calls this the "User OAuth Callback Flow (In-App)".